A payments team in San Francisco builds a "yesterday in Claude Code" digest. Developers complain that commits made on Monday evening turn up in Tuesday's numbers, and the author suspects a delay somewhere.

The cause is the time zone. Every date in the Claude Code Analytics API, the Admin API report of daily Claude Code usage, is in UTC. The required `starting_at` parameter takes YYYY-MM-DD format and stands for UTC midnight of that day, and the response covers that single day. A California evening already falls on the next UTC date.

A request with `starting_at=2025-09-08` returns records dated like this:

```json
"date": "2025-09-08T00:00:00Z"
```

The digest should compute its date in UTC instead of reading the server's local calendar, send it as a plain date with no time portion, and label the report as a UTC day so that readers know where the boundary falls.